**Allowed sites in Claude Desktop 3P settings**

**Allowed sites** is a list in Claude Desktop on third-party (3P), found in **Settings > Desktop app** or **Settings > Code**. When a user adds a private-network site there, Claude Desktop stops asking before each built-in browser action on that site. The list applies in Code sessions and in tasks that aren't threads of a project with a project chat. It has no effect where the organization's configuration sets `mcpPersistentAlwaysAllowEnabled` to `false`, and it doesn't apply in a scheduled task's run.